**Is Claude Opus 4.6 about to be shut off? I saw it marked "legacy" and we still run it in production.**

Claude Opus 4.6 is still available. Its lifecycle status is "Active (legacy)", so requests to `claude-opus-4-6` continue to work. The model was released on February 5, 2026, and Anthropic's commitment is that retirement comes no sooner than February 5, 2027. Read that date as the earliest possible retirement, not as a scheduled shutdown day. Anthropic does suggest that you consider migrating to Claude Opus 5.6, which is the current Opus model, and it publishes a migration guide describing what changes when you move from Claude Opus 4.6 to Claude Opus 5.6.